**By-value tool definitions: what gets processed as new input**

A by-value tool definition is a complete tool specification sent in a `tool_addition` block of an appended system message (Claude Messages API, beta header `inline-tools-2026-09-15`). Because it is appended, neither the `tools` array nor any earlier message is altered. The prompt cache, which matches on an unchanged prefix of the request, still hits, and the appended message is the only new input to process. One exception applies when `tools` holds no non-deferred tool, meaning no entry without `defer_loading: true`. In that case the first tool defined by value costs one full cache miss.